# Troubleshooting: canceling a Claude Message Batch did not go as expected

These entries cover the Cancel a Message Batch endpoint of the Claude Message Batches API. A Message Batch is a group of requests processed under one ID.

**Symptom: requests keep finishing after the cancel call.**
This behavior is normal. Initiating cancellation puts the batch in a `canceling` state, and in that state the system may complete in-progress requests that are non-interruptible before it finalizes the cancellation.

**Symptom: the canceled count is zero.**
A cancellation can produce no canceled requests when the requests were non-interruptible. Look at the `canceled` field of `request_counts` next to the other counts. A sample response shows five of them:

```json
"request_counts": {
  "canceled": 10,
  "errored": 30,
  "expired": 10,
  "processing": 100,
  "succeeded": 50
}
```

**Symptom: the count is above zero, but it is unclear which requests it covers.**
The `request_counts` object holds totals only. Check the individual results within the batch to identify the canceled requests. On the Claude API, the sample response has a `results_url` of the form `https://api.anthropic.com/v1/messages/batches/{message_batch_id}/results`.

**Symptom: the call returns HTTP 400.**
Read `error.details.error_code` in the response body. The cancel endpoint has two specific codes, and both arrive with status 400, so the status alone cannot tell them apart:

- `claude_code_key_creator_not_member`
- `organization_on_hold`

The endpoint can also return the general HTTP errors that any Claude API method can return, so a failed call does not always carry one of those two codes.